**Q: I'm new to this and I sit through a lot of meetings every week. If I add the Vibe AI plugin to Claude, what can I actually do with it day to day?**

The Vibe AI listing in the Claude marketplace describes four uses. First, you can search transcripts across meetings, so a search is not limited to one recording. Second, you can get the summary and the outline for any meeting. Third, you can find action items together with who owns them. Fourth, you can look up memos that you captured on the go. The meetings and calls in question are the ones captured with Vibe Bot, Vibe Dot or the Vibe AI app, and Claude's answers come from your Vibe AI record.